**Q: How does the clinical-trial-protocol skill organize its research findings?**

In Anthropic's clinical-trial-protocol skill (healthcare plugin, anthropics/healthcare repository), the research step has Claude synthesize what it found into five categories:

- **Study design** covers the most common design, comparators, blinding and phases.
- **Endpoints** covers primary and secondary endpoints, measurement methods and timing.
- **Sample size** covers the range by phase or study type and powering considerations.
- **Duration** covers the treatment period, follow-up and total duration.
- **Population** covers common inclusion/exclusion criteria, age ranges and disease severity.

This synthesis comes after the ClinicalTrials.gov searches for similar trials and published protocols, and before the findings are saved to a file.